Thirty minutes per asset, down from a day or longer, is the marketing legal review turnaround Anthropic reported on August 28, 2026. The company attached a caveat: such figures reflect what individual employees experienced, and results differ by task, connected tools and setup. The reduction came from a dedicated Slack channel in which every marketing asset gets its first examination from Claude Tag, Anthropic's product for tagging @Claude in chat threads. The channel's creator was product counsel Molly Villagra of the legal team.